**Is Claude Mythos 5.1 a more powerful model than Claude Fable 5.1? I'm wondering whether I'm missing an upgrade by staying on Fable 5.1.**

No, the two names refer to the same model. Claude Mythos 5.1 is Claude Fable 5.1 offered to verified organizations, and the specifications and pricing of the two are identical. What separates them is who can use them: Claude Mythos 5.1 (`claude-mythos-5-1` on the Claude API) is restricted to organizations that Anthropic has verified through one of its verification programs. Switching from Claude Fable 5.1 to Claude Mythos 5.1 wouldn't change your context window, your output limit, or your price per token.